The sample continuation instruction for Claude 4.6 and later models reads: "Your previous response was interrupted and ended with [previous_response]. Continue from where you left off." It goes in a user message of a new Messages API request after a stream has been interrupted, with the content received so far filled in at the placeholder. In Python, where `partial` holds the saved text, the message is:

```python
continuation = {
    "role": "user",
    "content": f"Your previous response was interrupted and ended with {partial}. Continue from where you left off.",
}
```

Streams with structured outputs or strict tools are excluded. Their partial output is discarded and the request is sent again.